**Hi, I'm pretty new to this, and our team hasn't decided yet whether Claude fits our product. I assumed Anthropic's webinar with Letta and Browserbase was only for people already building on Claude. Should I skip it?**

It is meant for you as well. Anthropic addresses the on-demand webinar "Building Agents with Claude Opus 4.8: Live Demos with Letta and Browserbase" to two audiences: people evaluating Claude for their product and people already building on it. Its description reads, "Whether you're evaluating Claude for your product or already building on it, this session delivers practical insights from two teams pushing the frontier of what agents can do." Those two teams are Letta and Browserbase, which demo how they integrated Claude Opus 4.8 into their products.